Suppose a user asks a Claude Managed Agents agent a quick follow-up question while one of its tool calls is taking a long time. In an ordinary session the question gets no answer for the moment, because the agent takes no further action until the outstanding calls return results. For the agent to respond, or to make progress on something else during the wait, the session needs async tools. That capability can't be assumed: only sessions that were created with async tools have it.